**How to Install and Set Up Anthropic's Small Business Plugin**

**Step 1: Install the plugin.** The method depends on the product. Cowork users install the Small Business plugin from claude.com/plugins. Claude Code users run two commands in order, the first to add the marketplace and the second to install the plugin from it:

```bash
claude plugin marketplace add anthropics/knowledge-work-plugins
claude plugin install small-business@knowledge-work-plugins
```

**Step 2: Say "get me started".** This phrase begins a 15-minute setup. The setup connects the first two tools, proves value with one real run, learns the business, and captures the brand so that every report comes out in the business's colors.

**Step 3: Describe what is needed.** From this point on, requests are made in ordinary language.

Two situations can come up along the way.

*No tools are connected yet.* A connector links Claude to an outside tool, and the plugin never requires one. Every skill still works from a CSV export, a pasted email, an uploaded PDF or plain conversation. In the words of the plugin's README, "Connectors make it deeper, never mandatory."

*A tool is listed twice.* This may happen when the tool was connected before the plugin was installed. One entry sits under the user's own connectors, and the other sits on the plugin's Connectors tab. Both refer to the same tool and either one works. The plugin uses whichever entry is authorized, so there is never a need to connect both.